The Security posture endpoint of the Compliance API has its own rate limit, which is lower than the shared limit of 600 requests per minute that covers every `/v1/compliance/*` endpoint. Like the shared limit, it is keyed to the parent organization. Each request that passes the shared limit is then counted against the endpoint's limit as well. If the endpoint's limit refuses it, one request of the shared budget has already been spent.